A payment or customer message could go out without a check-in if permissions allow it, because certain settings let Claude proceed unprompted, and such a setting might be the user's default. Where money or customers are involved, the safe setup is to review the permission settings along with what every tool is permitted to do, have Claude ask first, and read each action ahead of approval. This warning applies to the Claude for Small Business plugin, even though its skills tell Claude to seek approval before sending, posting or paying.